Spring stock has arrived at Owen's outdoor gear business. He has new tents to list, a few jackets whose prices and titles need correcting, a discontinued stove to take down, and stock levels that differ by region and by shop.

Google Merchant Center by Markifact, a Claude marketplace plugin, assigns this work to the skill `google-merchant-center-products`. It adds, updates and removes Google Merchant Center products through Markifact, so the new tents, the jacket edits and the stove's removal all fall within it. The skill is used for product data such as titles, prices, availability and identifiers. It also covers regional and local inventory, which is where Owen's area-by-area and shop-by-shop stock belongs. According to Markifact's listing, each change is held until he approves it.